**Could you explain what "band breaches" and "cash drag" report in the Claude for Financial Advisors drift analysis? I keep seeing both labels.**

Both are entries in the Flags section of the portfolio-rebalance-review drift-analysis template in Anthropic's Claude for Financial Advisors plugin. "Band breaches" lists each sleeve, a slice of the allocation, that sits outside its band, along with by how much. "Cash drag" gives cash as a percentage of the household set against the cash sleeve of the reference (the IPS, model or target bands the review uses), plus any known reason the cash is being held. Either entry reads "none" when there is nothing to report.